Before each sale, an auction house photographs around 450 lots and wants Claude to draft the catalog descriptions in one Claude API call, so that the tone stays consistent.

Whether that works depends on the model. A single request can include up to 600 images or PDF pages. For models with a 200k-token context window (the text the model can reference while it responds), the cap is 100. The 450 photos are under the cap of 600, but on a 200k-token model they need at least five requests. The "All models" table shows which window a given model has.

Staying under the count is not the only condition. With many images or large documents, a request might reach the request size limits before it reaches the token limit, so the developer should check the total size of the photo set as well.